SEP-2575, "Make MCP Stateless" (created 2025-06-18), has reached Final status and is preserved as a historical record of the stateless Model Context Protocol (MCP) design as accepted. Its design text does not reflect protocol changes made after finalization, though an appended list tracks changes such as PR #3002 and PR #2953. The authoritative, up-to-date requirements are in the current MCP specification at modelcontextprotocol.io/specification and its changelog.